The coordinator in a Claude Managed Agents (beta) roster that pairs a large model with a small one holds on to three jobs: planning the work, checking what comes back, and producing the synthesis. Bulk reading goes to the worker, the roster agent defined on the small model. A typical pairing has a research lead on `claude-opus-5-6` and a web researcher on `claude-haiku-5-5`, with the lead's `system` prompt telling it to keep verification and the final synthesis for itself.